**A full-width revenue trend for later slides**

When a multi-year trend needs the whole width of a 4:3 slide, a chart 9.4 inches wide and 5.5 inches tall can start at 0.3 inches from the left and 1.2 inches from the top. With `pptx.charts.LINE` in PptxGenJS, a smoothed line with visible values, 11pt labels and a bold 14pt title is configured as:

```javascript
x: 0.3, y: 1.2, w: 9.4, h: 5.5,
chartColors: ['FF6B35'], showValue: true, lineSmooth: true,
dataLabelFontSize: 11, catAxisLabelFontSize: 11, valAxisLabelFontSize: 11,
title: 'Revenue Trend & Forecast', titleFontSize: 14, titleBold: true
```

This setup, meant for subsequent slides rather than the first page, is the line example in fsi-strip-profile, a skill in Anthropic's investment-banking plugin (anthropics/financial-services).